A newsroom uses Claude in three places: reporters draft in claude.ai, engineers work in Claude Code, and a nightly fact-gathering agent runs on Claude Managed Agents. Hearing that Claude Fable 5.2 rejects requests whose history was edited, the tech lead starts scheduling an audit of all three.

She can cancel it. The rule that she heard about is the prefix check, which on Claude Fable 5.2 and Claude Mythos 5.2 returns a 400 error when the `system` prompt, the `tools`, or an earlier message has changed since the model produced a thinking block. It changes nothing when Claude Code, claude.ai, Claude Managed Agents, or the Claude Agent SDK builds the requests, and all three newsroom uses fall on that list.

The audit matters only where the newsroom's own code builds requests, such as a script that calls the Claude API directly.